Outbound traffic from a laundromat equipment-repair assistant passes through an internal routing table, and the developer has to write down which addresses are involved when a franchise owner starts agreeing to pay for Claude usage, and who calls each one.

Starting a Linked billing approval (Claude Platform OAuth beta) involves two URLs on `auth.claude.com`:

1. Your back end POSTs a pushed authorization request to `https://auth.claude.com/v1/oauth/par`. This request passes the approval's details from the back end instead of through the browser, and its response contains a `request_uri`.
2. Your back end redirects the browser to `https://auth.claude.com/oauth/authorize` with your `client_id` and that `request_uri`.

In Python, where `response` is the result of the POST:

```python
query = {"client_id": CLIENT_ID, "request_uri": response.json()["request_uri"]}
approval_url = f"https://auth.claude.com/oauth/authorize?{urlencode(query)}"
```

The owner then signs in, selects the organization that pays, and approves. Endpoints can change during the beta.